The International Rescue Committee's Claude-built dashboard flagged a rise in consultations for sexually transmitted infections (STIs) among people under 18. Across three health facilities, the average went from 21 per month to 88, more than four times higher, since April 2025. The health team investigated and concluded that awareness of its youth-friendly services, and access to them, had increased. Kristy Crabtree of the IRC said the team confirmed from the data that its modified approach to youth outreach was having a positive impact.